**`user_id_upsert` in LiteLLM for Claude Desktop single sign-on**

`user_id_upsert: true` makes a LiteLLM gateway create a user record the first time someone signs in through Claude Desktop single sign-on. It suits a gateway that has no existing user records to preserve. Add it under `litellm_jwtauth`, and leave the other token-validation settings in place. With Okta's `sub` claim as the user ID, the block reads:

```yaml
general_settings:
  enable_jwt_auth: true
  litellm_jwtauth:
    user_id_jwt_field: sub
    enforce_rbac: true
    user_id_upsert: true
```

The `JWT_PUBLIC_KEY_URL`, `JWT_AUDIENCE`, and `JWT_ISSUER` values under `environment_variables` stay as well.